**Q: Somebody mentioned a page-length limit for self-hosted Claude Managed Agents. Is it measured in characters, and do I set it agent by agent?**

It's measured in tokens, and the operator sets it once for the whole server. The setting is `web_tools.max_content_tokens`, which caps how many tokens of each fetched page the model reads. That cap covers every agent on the server.

Add it to the settings file and apply the change. Be aware of a side effect: putting this setting in place also turns on the web tools, `web_search` and `web_fetch`, which are otherwise off by default. Their queries and URLs can then carry session text to the search service and to fetched sites.